To give Claude real-time insight into Python code, such as spotting type errors, jumping to where a name is defined, finding the places it is referenced, or showing hover information, the Claude marketplace offers a plugin that works through the Pyright language server. MSApps built it, and it appears in the marketplace under the name MSApps Python LSP.